**Does Anthropic's financial services repo have anything ready-made for looking at ARR cohorts and LTV/CAC?**

Yes. The `anthropics/financial-services` GitHub repository, which Anthropic calls Claude for Financial Services, includes a slash command named `unit-economics` in its private-equity vertical plugin. A vertical plugin there is a bundle of skills, slash commands and data connectors for one area of financial services. The command is defined in the file `plugins/vertical-plugins/private-equity/commands/unit-economics.md`, and its front matter carries this description:

```
description: Analyze unit economics (ARR cohorts, LTV/CAC, retention)
```

ARR stands for annual recurring revenue, and LTV/CAC is the ratio of customer lifetime value to customer acquisition cost. The repository's README notes that its agents draft analyst work product for review by a qualified professional and that nothing in the repository is investment advice.